"Claude just can't remember player preferences," concludes a developer of a board-game recommendation agent. She gave the agent a memory store, yet the eval score with it matches the score without it, and she is ready to drop the feature.

That conclusion comes too early. The `/claude-api hillclimb` workflow on Claude Platform, which improves an app round by round against a fixed eval, says that when a result looks as though a mechanism does nothing, the wiring gets checked before the model gets blamed. A flat score could come from a store that was never connected, not from any limit in the model.

She should write a value to the memory store and read it back through the same path the eval uses. Had the mechanism been a tool, she would confirm that it shows up in the agent's tool list.